Scores survive a restart of the Agent Battle event server because a snapshot sits on disk or on a volume, and bots come back within seconds, according to the HOST.md runbook. A host gets to a restart in stages. A frozen cast view, the page on the projector, calls first for a tab refresh. Should that fail, the next thing to test is `EVENT_URL/api/config`. No response there means restarting the service through the hosting dashboard, which on Fly is `fly apps restart <app>` or the button in the web UI.